The message bus, a multi-agent pattern where agents publish and subscribe to events through a router, is harder to trace because of the flexibility of event-driven communication. Anthropic's post "Multi-agent coordination patterns" gives the case of an alert that triggers a cascade of events across five agents: understanding what happened requires careful logging and correlation. Anthropic adds that debugging is harder than following an orchestrator's sequential decisions.